**My agent refreshes a status line in the system prompt before each request. Harmless on Claude Fable 5.2?**

It isn't harmless. Claude Fable 5.2 uses preserved thinking, so its earlier thinking blocks depend on the history that came before them. When harness code changes the system prompt, the tools, or an earlier message between requests, every thinking block after the changed point becomes invalid, and by default the Messages API rejects the request. Put the new status in the newest turn instead. Keep the history append-only, meaning you add to the end and leave earlier content untouched, with compaction and context editing as the exceptions. An append-only history drops no thinking and keeps the cache hit rate high.